**Five numbers that describe a RAG pipeline's quality**

Measuring the retrieval step separately from the final answer takes more than a single score. Four values cover retrieval (precision, recall, Mean Reciprocal Rank and F1), and one covers the complete pipeline (end-to-end accuracy). All five appear on screen, rounded to four decimal places, in the Python code of Anthropic's Claude Cookbook guide on retrieval augmented generation (July 2, 2024):

```python
print(f"Average Precision: {avg_precision:.4f}")
print(f"Average Recall: {avg_recall:.4f}")
print(f"Average MRR: {avg_mrr:.4f}")
print(f"Average F1: {f1:.4f}")
print(f"End-to-End Accuracy: {e2e_accuracy:.4f}")
```

This block reports the results of the guide's Level 2 evaluation, named Summary Indexing.